**Pairing session: a new administrator runs the mapper URL test**

Priya is learning to test a Keycloak realm that accepts workload authorization grants from a self-hosted Claude Managed Agents deployment. Tom built the realm.

**Priya:** The tests for accepting grants include one with another audience. How do I run that in Keycloak?

**Tom:** Each client scope has an **Audience** mapper that holds the MCP server's URL. Change that URL in the mapper of every scope. Then the test agent calls a tool, and the session's deployment log has to contain `did not accept`.

**Priya:** Which agent is the test agent?

**Tom:** One that you add with the ordinary steps: a user with no group, its roles, and a link to the identity provider. The difference is that you give it the role of every scope. Anyone who can start its sessions therefore has every scope, so its user gets deleted after any testing.

**Priya:** I made a successful call a moment ago. Can I keep that session open?

**Tom:** No. Every call needs a new session, and it needs a vault credential with every scope. Change the URLs, call, read the log, put the URLs back, and make the same call once more in another new session. That last call must work.

**Priya:** Suppose the call goes through even with the wrong URL.

**Tom:** Then the test failed. You fix that check and rerun every test, including the ones that passed earlier.

**Priya:** Could I do this while other agents are busy?

**Tom:** Not this one. Changing the mapper URL can stop any agent, as can every test change except removing a role from the test agent's user.